**Decision guide: will your Claude application run on Claude Models on Google Cloud (Google managed)?**

Claude Models on Google Cloud (Google managed) is the offering that Google operates as part of Agent Platform. It serves the Messages API, but several Claude Platform features are missing, so compare your design against the gaps before you commit.

*How do images and documents reach the model?* If your code uploads them through the Files API or points to them by URL, it needs rework. Neither input source is supported on this offering.

*Which tools does the application call?* Three server-side tools are unavailable: code execution, web fetch, and advisor. Web search, bash, browser use, computer use, memory, and text editor tools are supported.

*Does it rely on agent infrastructure?* Agent Skills, the MCP connector, and programmatic tool calling aren't supported, and neither is Claude Managed Agents.

*Which endpoints does it hit besides Messages?* The Message Batches API, Models API, Admin API, Compliance API, and Usage and Cost API are all absent here.

*How does it fall back to another model?* A request can't use the `fallbacks` parameter, because server-side fallback isn't supported. This gap has a named replacement, the client-side fallback pattern.

*How large are the requests?* Claude 4.6 and later models and Claude Mythos Preview have a 1M-token context window on this offering, and every other Claude model has 200k tokens. Agent Platform separately caps each request payload at 30 MB. An application that sends big documents or many images may reach that cap while it still has tokens to spare.